Interactive user interfaces, HTTP server discovery, skills, tasks and events each have a finalized proposal in the Model Context Protocol (MCP). Interfaces are covered by MCP Apps in SEP-1865 (2025-11-21), discovery by MCP Server Cards in SEP-2127 (2026-01-21), skills by SEP-2640 (2026-04-23), tasks by SEP-2663 (2026-04-27) and events by SEP-3415 (2026-10-05), with creation dates in parentheses. These five Specification Enhancement Proposals (SEPs), each with status Final, make up MCP's Extensions Track.